# Design note: user-started and automatic import in Claude Desktop on 3P

The `claudeAiImport` object in Claude Desktop on 3P (third-party deployments, since 1.10628.0) offers two independent import paths, and they activate content differently.

With `enabled` (default false), the user starts the import in Settings → Import & export. It accepts a Claude.ai data export, earlier sessions on the device, or another device's Claude Desktop export that the user confirms as their own. That last file comes from `exportEnabled` (default false, inactive unless import is enabled, unrelated to `/export`). The zip includes any passwords or API keys in the exported data and is sensitive.

With `automatic3pImport`, the app copies the computer's earlier third-party sessions once, in the background, and most chats and tasks continue unconfirmed. When unset it is off, apart from Admin Console organizations. Elsewhere it needs `deploymentOrganizationUuid`, and it copies only sessions stored before then.

| Content | Another device's export, through `enabled` | `automatic3pImport` |
| - | - | - |
| Memory | Applies at once, like some app preferences | Used at once, unreviewed |
| Scheduled tasks | Arrive off; need `scheduledTasksEnabled` | Run if they were on |
| Plugins | Arrive off; need `userPluginUploadsEnabled` | Copied unless that key is off; can run programs |
| Skills | Arrive off; need `skillCreationEnabled` | Copied unless that key is off |
| Artifacts | Non-live ones can be listed and opened, unless the type's setting is off | Copied |

On the user-started path, local MCP servers start when added in a dialog and need `isLocalDevMcpEnabled`. The automatic path also puts global and project instructions, Instructions for Claude, and project descriptions to use unreviewed, and copies project and task folders that Claude can read and change. A scheduled task in Auto or bypass permissions mode gets Auto mode if its tab offers it (`autoModeEnabled`).